Two prefixes tell the IDs apart when you manage what Claude loads in Slack: `capp_` starts the ID of a Bundle, and `plugin_` starts the ID of a plugin on it. They appear together in JSON such as this:

```json
{"type": "bundle_plugins", "bundle_id": "capp_011CZkZjLP1cWxj5EtMmdgbq", "plugin_ids": ["plugin_01Hq3vX8kZcN2mB7pR4tY9wL"]}
```

That object is the response for a Claude Tag Bundle's plugins, here showing a Bundle that holds one plugin. It comes from the Claude Tag API, a beta restricted to Claude Enterprise organizations.